Reviewing recent events for his tenant, administrator Kwame spots a settings change attributed to Anthropic. It saved a 24-hour inactivity limit that nobody on his housing authority's team remembers entering.

The entry comes from Claude for Government release 2026.11.24.1, which changed the default **Session idle timeout** from 24 hours to 12 hours. An existing tenant that was on the old default kept 24 hours as a saved value, and the Compliance API shows that saved value as a change by Anthropic. Kwame's tenant therefore still has a 24-hour timeout, and it stays that way until an administrator acts. He can leave it, change it to another value, or select **Reset to default**. The reset now gives 12 hours, so choosing it would halve the timeout his members are used to.